**Our organization uses Claude's HIPAA configuration and we have a BAA. Once our owner enables plugins, they fall under the BAA like the rest, so PHI is fine in them, yes?**

No. For an organization on the HIPAA configuration, the BAA does not cover connectors, plugins, or skills in Claude. An owner turning them on doesn't change that, because enabling makes them available without extending coverage to them.

Keep protected health information (PHI) out of all three: connectors, plugins, and skills. This applies if an owner of your Team or Enterprise organization turns on the Skills setting, which is renamed Plugins on November 30, 2026, to keep plugins working in the Claude Desktop app.